A language teacher's Claude Code mod has a `/grade` command. Its hook sends a sentence to `$.model.complete` and returns `Passed` when the reply starts with `PASS`, otherwise `Try again`. She wants to check both outcomes on demand without running a model.

With `claude plugin test`, a stub answers the call in Claude Code's place with a fixed reply:

```typescript
import { expect, test } from 'claude-code/testing'

test('a passing grade is reported', async ($, on) => {
  on('model.complete', () => ({
    value: {
      isAnswered: true,
      text: 'PASS\nNice sentence.',
      usage: { input_tokens: 10, output_tokens: 5, cache_read_input_tokens: 0, cache_creation_input_tokens: 0 },
    },
  }))

  const answer = await $.command.run({ command: 'grade', args: 'The cat sat on the mat.' })
  expect(answer.text).toBe('Passed')
})
```

The reply her hook receives is the object under `value`. For the other branch, she adds a second test whose stub returns a `text` starting with `FAIL` and expects `Try again`.